**Can I keep using Claude past my plan limit without waiting for the reset?**

*I do long working sessions and can't afford a hard stop in the middle. Is there a way around that?*

Yes, on a paid Claude plan. Enable usage credits in Usage settings, and reaching a five-hour session limit or any of your weekly limits no longer halts your work. Your requests move over to pay-as-you-go pricing, drawn from your usage credits. Two things can still stop you after that switch: reaching your monthly spend limit, or running your usage credit balance down to nothing while auto-reload is off. Until one of those happens, requests continue to go through.